**Q: What details do I need from the network team to aim the chart's Anthropic egress rule at our forward proxy, and where do they go? Claude Enterprise MCP tunnel, Helm, already serving.**

Get the forward proxy's IP ranges and its port. Both go into `networkPolicy.egress.anthropic` in `values.yaml`.

Because your stack is running, hold the edit until the tunnel client's `doctor` command shows that each pod uses the forward proxy. The edit is the first step of finishing the egress policy, the change that removes the pods' direct route to Anthropic, and a client still connecting directly would lose its connection. The remaining steps are removing the forward proxy from `networkPolicy.egress.mcpServers` and applying the change to the running stack.